The comps-analysis skill in anthropics/financial-services gives Claude two layout instructions for the place where company data ends and the statistics rows (Maximum, 75th Percentile, Median, 25th Percentile, Minimum) begin. Claude leaves one blank row between them for visual separation. It also does not insert a header row reading "SECTOR STATISTICS" or "VALUATION STATISTICS" above the statistics in the comparable company spreadsheet.